**Why not study the worst-scoring cases?**

Putting the lowest baseline scores into train looks efficient, since train is where transcripts get read and fixes for a Claude app get proposed. It backfires in two ways. The changes end up fitted to the pathological tail, because that is all the analyzer ever sees, and the chosen cases drift back toward the mean on a second run regardless. Eval hill-climbing avoids both problems with a random draw between train and test, stratified by `tags[0]` and never based on baseline score.